"Hunger is an income and root cause problem, and software is how we get at the problem one household at a time." The speaker went on to say that Claude had left his organization's convictions as they were while speeding up its ability to act on them. Those remarks appear in Anthropic's case study of Mid-Ohio Food Collective, maker of the FreshTrak pantry platform, and they come from its Chief Innovation Officer, Nick Davis.